**Q: I'm building a little dashboard of Claude Code usage. Which activity types cover sessions, and where do tag changes on scheduled tasks show up? I can't find anything with "scheduled" in that name.**

A Claude Code session is one coding interaction with Claude, and the Compliance API activity feed (`GET /v1/compliance/activities`) records its lifecycle with these types:

- `ccr_session_created`: a session was created.
- `ccr_session_deleted`: a session was deleted.
- `ccr_session_updated`: its settings were updated.
- `ccr_session_tags_updated`: a value was set or changed for some tag keys, or removed for others.

What the apps call a scheduled task is also called a Claude Code routine, so its tag changes appear as `ccr_routine_tags_updated`, which likewise covers values set, changed or removed.